**Calling the Claude Enterprise sign_out endpoint from curl returns 400. Key has write:members. What's missing?**

Most likely the beta header. `POST /v1/organizations/users/{user_id}/sign_out`, the Admin API endpoint that signs a member out of Claude on every browser and device, is in beta for Claude Enterprise organizations. Every request has to include:

```
anthropic-beta: admin-user-sign-out-2026-10-08
```

Leave it off and the API returns 400, with an error message that names the value, so reading the response body will confirm the cause.

The SDK and the `ant` CLI add this header automatically. Should your installed version of either one lack the endpoint, send the request over HTTP and set the header yourself, along with the `anthropic-version` header.